# System prompts in the Claude Agent SDK: three starting points

A system prompt is the initial instruction set that defines Claude's behavior, capabilities and response style for a whole conversation. The Claude Agent SDK controls it through one option, `systemPrompt` in TypeScript and `system_prompt` in Python, and offers three places to begin.

**The minimal default** applies when the option is left unset. It covers tool calling and leaves out everything else in Claude Code's prompt, including the security and safety instructions. It suits a thin tool-calling loop that has no agent persona and receives all of its behavior through the user prompt.

**The `claude_code` preset** is the same prompt that the Claude Code CLI runs with, containing tool usage instructions along with security and safety instructions. In TypeScript it is written as:

```typescript
systemPrompt: { type: "preset", preset: "claude_code" }
```

The Python form is:

```python
system_prompt={"type": "preset", "preset": "claude_code"}
```

**A custom string** is a prompt that the developer writes. The SDK sends that text and nothing more, so any tool guidance or safety instructions that the agent still needs become the developer's job to supply. Agents whose surface, identity or permission model differs from Claude Code's, and agents that do non-coding work, start here.

One question separates the preset from a custom string: how much does the agent resemble Claude Code? Claude Code is a coding agent that operates in a repository while a human watches its streaming output and steers the work. A CLI or IDE-like coding tool of that kind, where Claude Code's defaults are wanted, should take the preset. As a product moves further from that picture, the case for writing its own prompt grows stronger.